**Discovery in Agent Skills**

Discovery is the first stage in how an agent works with Agent Skills, and it takes place when a chat session starts. The agent scans the default skill directories, such as `.agents/skills/` in VS Code, and finds the skills stored there. From each skill's `SKILL.md` file it reads only the `name` and `description` fields. Those two fields are just enough for the agent to know when the skill might be relevant.